# Expired sign-ins and scheduled tasks in Claude Desktop on 3P

Two kinds of sign-in affect a scheduled task in Claude Desktop on third-party (3P), and only one holds the run back. In deployments where users sign in to a gateway, an inference provider, or a bootstrap server, runs don't start while that sign-in is expired. The user receives a notification, signs in again, and the runs then begin. A signed-out connector doesn't stop anything: the run goes ahead without that connector. Its notification then names the connector after the words **Reconnect** or **Couldn't use**.